**My teardown helper for Claude Managed Agents always interrupts a subagent thread and then archives it. Is the interrupt needed every time?**

Only when the thread is running. In Claude Managed Agents (beta), archiving a session thread succeeds only if it is `idle`. A thread that waits on `requires_action`, meaning it needs something from your client such as a tool permission, counts as idle, so you can archive it directly.

For a running thread, send the interrupt first. In Python:

```python
client.beta.sessions.events.send(
    session.id,
    events=[{"type": "user.interrupt", "session_thread_id": thread.id}],
)
archived = client.beta.sessions.threads.archive(thread.id, session_id=session.id)
print(archived.status, archived.archived_at)
```

Keep `session_thread_id` in the event, because omitting it interrupts every non-archived thread in the session, including the primary. None of this applies to a workflow run's threads, which you can't archive while the run is open.